The `organization` target in the Claude Enterprise Plugins API stands for an organization-owned plugin's own organization-wide installation setting. Setting it ends inheritance from the marketplace's default, and this holds even if the chosen value equals that default. `organization_installation_preference_inherited` turns `false`, and later changes to the marketplace default no longer reach the plugin. Removing the organization-wide setting with `DELETE /v1/organizations/plugins/{plugin_id}/installation_settings/organization` puts the plugin back on its marketplace's default. Settings held by groups are not affected by that removal.